**Q: I'm new to Claude for Teachers. When the check-for-understanding skill makes a math handout, do I have to strip out answer hints before I give it to my class?**

The skill is written so that you shouldn't need to. Anthropic's `k12-check-for-understanding` instructions treat stems (the question text) and answer choices as student-facing. Claude is told to give them no annotation, symbol, label, bolding or formatting that identifies the key (the correct answer), references an error pattern or names a next step. The stated purpose is that drafting them clean once "makes the handout safe to hand over unedited." What each response reveals and what to do next are covered in the teacher-facing notes instead.